**Q: I'm new to this and clicked all around Claude Desktop's configuration window, but I can't find a setting for downloading files from my SSH host. Is there one?**

There is, under **Code surface** in the in-app configuration window, where the key is named `remoteFileDownloads`. Two conditions have to hold for it to show: you're running Claude Desktop 5.11492.0 or later, and Code is enabled. If either is missing, that explains the gap.

You can change the value there yourself to `limited`, `all`, or `none`, and it covers downloads from SSH hosts and from Code sessions in WSL. Your choice may not be the one that applies, though. A device profile containing only app-behavior keys and holding `remoteFileDownloads` takes precedence over the in-app value.